The Bloomberg Law plugin for Claude is aimed at legal teams. In the words of its Claude marketplace listing, it is "Built for legal teams that need reliable docket research, case monitoring, and workflow integration powered by Bloomberg Law." The plugin connects Claude to Bloomberg Law MCP, which provides access to dockets from federal and state courts.